Suppose a colleague shares your seat tier in Claude for Government, meaning your organization gave you both the same set of allowed models, yet their model picker lists a model that yours lacks. Or suppose an error tells you that the app is too old for a model. Both situations call for a Claude Desktop update, since certain models run only on a newer release. You can install it yourself or have your IT administrator do it.